# Troubleshooting: errors on requests that use async tools

This entry covers the Claude Messages API. A *running result* is a `tool_result` with `status: "running"`, a *late result* is a further result for a call already answered, and the *wait tool* is the declared tool that Claude calls when it has nothing to do until a result arrives.

**400 error when the request sets `compaction`.** On-demand compaction rejects any request whose `messages` has a running or late result, including when all calls have finished. Switch to compaction at a token threshold with the `compact_20260112` edit.

**400 error on a late result after trimming history.** The call was probably still running at a `compaction` block, meaning its last result before the block had `status: "running"`, and the messages before the block were dropped. Restore them and retain them even once the call ends. With them present, later results are accepted with or without a summary in the block.

**400 error after a `tool_removal` block.** Check whether the wait tool was withdrawn. A request with a running or late result needs the wait tool available after the last message. Withdrawing the slow tool itself isn't the cause, since its call still accepts late results.

**400 error with `fallbacks` set.** If the request has the wait tool, a running result, or a late result, each listed model has to support async tools. Remove any that don't.

**400 error with the advisor tool.** Under the same three conditions, the advisor's `model` has to support async tools as well.

**`errored` results in a batch.** Batch processing doesn't offer async tools. A batched request that includes the wait tool or a result `status` ends as `errored`. Send async conversations as regular Messages requests.